**Guideline-generation skill: default save location**

The guideline-generation skill is part of Tribe AI's Brand Voice plugin for Claude Cowork, published in Anthropic's knowledge-work-plugins GitHub repository. It builds brand voice guidelines from brand documents, call transcripts, discovery reports or direct user input. Step 8 of its generation workflow, titled "Save for Future Sessions", writes the finished guidelines to a default location inside the user's working folder:

```
.claude/brand-voice-guidelines.md
```